**Questions to settle before turning on CMEK for Claude Enterprise**

Customer-managed encryption keys (CMEK) let a Claude Enterprise organization encrypt covered data with its own key. These answers help a team prepare.

*Is the list of affected features complete?*
No. Anthropic's list of what CMEK turns off or changes is not exhaustive, and teams should review it together before setup.

*Are beta features safe to rely on?*
Not by default. Beta and research preview features might lack CMEK coverage and can break. Outcomes differ by feature: Claude Science and design systems are betas whose content is encrypted with your key, while Claude Security is a beta that is off regardless of settings.

*Can a scheduled task running in the cloud operate a member's computer?*
No. Computer access is the setting that permits this, for cloud runs of scheduled tasks and for chats on the web or in the mobile apps, and it can't be enabled under CMEK. It has no say over chats in Claude Desktop on that computer. Browser use is handled by Claude in Chrome, which has its own item under **Organization settings** in claude.ai.

*Will admins keep the same view of skill and connector usage?*
No. Chat usage is excluded, custom connector names are hidden, and custom skills and plugins appear under a placeholder name, in the claude.ai analytics dashboard and the Claude Enterprise Analytics API alike.

*Can members still share artifacts and rate answers?*
Artifacts can be shared inside the organization but not publicly. Thumbs up and thumbs down ratings are off.